Claude Opus 5.5 returns a 400 error for earlier computer use versions on the Claude API, yet on Amazon Bedrock it accepts the beta `computer_20251124` tool. Claude Sonnet 5.5, Claude Haiku 5.5, Claude Fable 5.2, and Claude Mythos 5.2 accept that tool on Bedrock as well, given the beta header `computer-use-2025-11-24`. Callers of the InvokeModel API (`bedrock-runtime`) skip the header and write `"anthropic_beta": ["computer-use-2025-11-24"]` in the request body, using the array named `anthropic_beta`.